The output rule for non-CCSS frameworks, in the math reference of Anthropic's `k12-lesson-differentiation` skill, applies when a Common Core (CCSS) standard serves as a proxy prerequisite for a teacher on another framework such as TEKS. Claude is told not to put CCSS codes in the main body of the teacher plan and to describe concepts in plain language instead. The code moves to a single footnote at the bottom: "* Prerequisite grounding uses CCSS [code] as the closest aligned standard for TEKS [teacher's code]."